A reply from a cycling team's IT contact lists a bucket name, a region and one Google Cloud identifier. The developer of a training-log analysis app notices that the region was chosen without any input from the vendor, and wonders whether one identifier is enough.

It isn't. To set up a customer-held Google Cloud Storage bucket with Enterprise Frontier Safeguards (EFS) on Claude Platform, the vendor needs four details from the customer: a new bucket name, its region, the Google Cloud project number and the project ID. Number and ID are both required.

The region also deserves a second look. A customer should receive the supported Cloud Storage regions and the organization policies to check before picking one. The developer sends the team those two items, asks it to confirm or change the region, and requests the missing project identifier.